**Claude Haiku 5.5 and adaptive thinking across clouds**

Claude Haiku 5.5 is the sole Haiku model listed for adaptive thinking, the feature where Claude decides for each request whether reasoning is needed and how long it runs. Through the Messages API it is available on Claude Models on Google Cloud (Google managed), on Microsoft Foundry (hosted on Anthropic), and on Microsoft Foundry (hosted on Azure). On this model a prompt does not reliably reduce thinking, so lower effort when less is wanted.